**Leaving a response out: what it does to the end of `messages`**

Leaving a response out means that an application on the Claude Messages API doesn't append one of Claude's responses to `messages`. Two examples are an empty response and a response that `max_tokens` stopped in the middle of a tool call. Since no assistant turn was added, the conversation still ends with the `user` message that the application sent last. For async tools, where slow calls are answered with `status: "running"` and their results follow later, a result that becomes ready at this point goes into that same `user` message.